Dana manages a team of sellers and is deciding which call tool to pair with a new plugin. She wants to know which tool comes with it for transcripts and whether there is an alternative.

In the Common Room plugin from the anthropics/knowledge-work-plugins repository, this falls under the Conversation intelligence connector category. Plugin files refer to it with the placeholder `~~conversation intelligence`, meaning whatever tool the user connects in that category. Zoom (via MCP) is the included server. Gong is the other option listed for the category.

Either tool fills the same placeholder, so Dana's choice is between the included Zoom server and Gong. The connector is optional, and the plugin's call-prep skill uses it to log what came out of a call from the call's transcript and analysis.